Constraints that the Claude API does not support, such as `minimum`, need a validation step on the response if violations are to be caught. In the Claude TypeScript SDK, one of the two structured outputs helpers compared here has that step: the Zod helper, `zodOutputFormat()`. The other, which accepts a plain JSON schema for `client.messages.parse()`, skips validation and reports nothing when such a constraint is broken. That helper is `jsonSchemaOutputFormat()`.

```typescript
// No response validation happens with this import
import { jsonSchemaOutputFormat } from "@anthropic-ai/sdk/helpers/json-schema";
```